**I already use Claude in chat all day. Isn't "working agentically" just a fancier name for the same thing?**

It's a different way of working. In a chat, you direct every step, which means the AI saves you time only while you are present to steer it. The Claude Academy course AI Fluency for Scientists (beta) describes working agentically as handing over a whole workflow, together with knowing whether you can trust the result. Learners who finish that part of the course have a tested skill that does a portion of their work the way they would do it, plus an agent that reports on their field every week.